**Keeping the endpoint address unchanged over AWS PrivateLink**

To let Claude Desktop reach an AWS PrivateLink endpoint at the same address it already calls, an administrator turns on private DNS for that endpoint. This applies to Claude Desktop on 3P deployments that connect to Claude Platform on AWS, the Anthropic-operated Claude API billed through AWS. The organization's firewall must also permit traffic to the inference provider hosts for Claude Platform on AWS so that the app can connect.